The `tool_result` block for a skipped browser toolset call has five fields in the Claude Python SDK, where the toolset class is in beta: `type`, `tool_use_id`, `toolset_name`, `content` and `is_error`. A manual loop, one written without the tool runner, builds it for every call that comes after a failed call in the same turn. Here `call` is the `tool_use` block being skipped:

```python
{
    "type": "tool_result",
    "tool_use_id": call.id,
    "toolset_name": call.toolset_name,
    "content": "Not executed: an earlier action in this turn failed.",
    "is_error": True,
}
```